**Preparing test dependencies for CI fix checks**

Tests cannot download anything, rely on services or see the home folder when fix-checking agents run them inside the sandbox of the Claude Security plugin's GitHub Action. To let them work, add a step before the action that installs their dependencies without modifying any tracked file, and guard it with the external-branches condition from CI.md. The sample that splits work into two jobs runs tests in the second job alone, so its condition adds a check on the job name:

```
(github.event.pull_request.head.repo.full_name == github.repository || !github.event.pull_request) && github.job != 'claude-security'
```